A research agent in the Claude API divides its work between two tools. Web search finds the sources. Code execution analyzes and synthesizes them, with Claude writing Python to process, tabulate or visualize the data.

```json
{
  "tools": [
    { "type": "web_search_20260209", "name": "web_search" },
    { "type": "code_execution_20260521", "name": "code_execution" }
  ]
}
```

Code execution runs server-side, so the application has no client-side sandbox to manage.